A lookback hit in Claude prompt caching, meaning a match found earlier than the `cache_control` breakpoint, has two effects. Only the blocks after the matched position are processed fresh, and a new entry is written at the current breakpoint. A 15-block Messages API request with its breakpoint on block 15 illustrates this: on hitting an entry at block 10, the system processes blocks 11 through 15 and writes an entry at block 15.